**Your refresh job gave up on one customer**

A background job has stopped renewing one customer's OAuth tokens after an error. Before contacting that customer, confirm that no suspension explains the failure and that nothing on your side caused it. Only when those checks come back clean does Linked billing (part of Claude Platform OAuth, a beta service) call for relinking, which for a connection with a refresh token is an unlink and then a fresh approval. The same order of checks applies when the refresh response itself was `invalid_grant`.